Worker build verification is something Anthropic cannot do for self-hosted sandboxes in Claude Managed Agents (beta). The worker is the process you run to claim work items and serve sessions in your own environment. Anthropic inspects neither your sandbox image nor your runtime. As a result, if a supply-chain compromise gets into your image, Anthropic's side has no means of detecting it.